**`user.tool_result` in Managed Agents**

`user.tool_result` is an event that the client sends to a Managed Agents session (beta, Claude API) to provide the result of running an agent-toolset tool. It is valid only on `self_hosted` environments. In those environments, sandbox-routed tools are executed by the client rather than by the server, so the client has to report what each call returned. Past results can be listed with a type filter:

```
GET /v1/sessions/{session_id}/events?types[]=user.tool_result
```